Empty `content` on an on-demand compaction response means that the Claude API wrote no summary. On-demand compaction (beta `compact-2026-09-04`) is requested with `"compaction": {"type": "summarize"}`, and this failure still arrives with HTTP status 200. The response has no `compaction` block, which is the signed summary that success would deliver. Its `stop_reason` is not `"compaction"` either: it is whatever value the summarization call itself ended with, such as `max_tokens` or `refusal`.